**Engineering Notes: Fine-Tuning, Retrieval and Serving at SK Telecom**

Anthropic's case study of SK Telecom (SKT) describes three technical elements in the company's customer service deployment of Claude. It does not give a Claude model version.

**Fine-tuning.** SKT has a Telco fine-tuned model, and the case study measures it against the base model. The share of low-quality responses was 68% lower in the fine-tuned model.

**Retrieval.** SKT connected its in-house RAG model to Claude for end-to-end retrieval-augmented generation (RAG), a technique in which retrieved documents inform a model's answer. Eric Davis, Head of AI Tech Collaboration Group at SKT, called the result "a killer combination." According to the case study, the integration boosted the performance of the Telco LLM (large language model) from 3.3 to over 4.3, which it presents as a major achievement in a Korean market with exceptionally high efficiency and service standards.

**Serving.** Amazon Bedrock served SKT's custom models and scaled resources rapidly, which the case study links to a stable launch of large-scale LLM services. Reaching the required performance took work. Davis said SKT "dedicated a lot of effort with Bedrock," and he explained that model accuracy was only part of performance, because "the throughput and latency had to meet our standards."

The deployment also drew on cooperation between the two vendors. AWS and Anthropic collaborated closely, and the case study says that this made issue resolution swift and the deployment process efficient.